**Questions from a Docker Compose operator about a new MCP tunnel CA in Claude Enterprise**

These answers cover a Claude Enterprise MCP tunnel on Docker Compose whose stored certificate authority (CA) was lost, so that setup added a new one. On a research preview tunnel they hold only for release 3.0.0 or later.

*Which machine do I log in to, and what must it have?*
Use the first host, where setup runs, and have OpenSSL 3 available. Run commands in the install's deployment directory.

*What do I run before anything else?*
Confirm that the CA in `data/` signed the server certificate in `data/`:

```bash
sudo openssl verify -no-CApath -no-CAstore -CAfile data/ca.crt data/tls.crt
```

Go further only when it prints `OK`. With a different result, revoke nothing.

*How can I tell that the proxy picked up the new certificate?*
Read its log, and repeat the command as needed:

```bash
docker compose logs --since 1h mcp-proxy
```

Look for `TLS certificate reloaded` and check its time. The line counts only if it was written after setup ran.

*The line hasn't appeared. How long do I keep trying?*
Two minutes. If it is still absent then, create the proxy and tunnel client containers again instead.

*My install has added hosts. Are they finished too?*
No. Copy the new server certificate from the first host to each added host. Don't run setup on an added host to get one: there it can add a second CA to the tunnel and replace that host's certificate.

*Can the old CA be revoked now?*
Not yet. A fingerprint comparison by an Owner (Owner or Primary Owner) and a passing tool call test come first.